**Output safeguards in the `tabular-review` skill**

The `tabular-review` skill belongs to the corporate-legal plugin in Anthropic's claude-for-legal GitHub repository. It directs Claude to turn a batch of documents into a table, one row per document and one column per data point, and it attaches safeguards at several levels of the result.

At the level of the file, every output gets the work-product header, which comes from the plugin's configuration.

Within the table, no cell stands unsupported. Each one carries a source citation or else a flagged state. The citation consists of a verbatim quote and its location in the document, and states such as `unclear` and `needs_review` mark the cells that are in doubt.

The summary delivered after the table is the third safeguard. It says explicitly that verification is required, and it reminds the reader that every cell is a lead, not a finding.

A fourth safeguard sits in the Excel workbook. Each data column has a `Verified` column that starts blank and is marked by the reviewer. Its purpose is to make the table's verification state auditable, so that checked and unchecked entries can be told apart at a glance.

All four depend on a lawyer returning to the documents. The skill states its limit in one sentence: "This is not a tool that lets you skip reading; it's a tool that makes reading faster." The citations show the lawyer where to look, and the `Verified` column records that the checking was done.